`CLAUDE_CODE_PROCESS_WRAPPER` and `CLAUDE_CODE_SHELL_PREFIX` both name a wrapper in Claude Code, but their scripts are not interchangeable. The first wraps Claude Code's own processes (v2.1.208 or later, ignored on Windows), and its launcher receives separate argv tokens to `exec`. The second wraps the shell commands Claude runs for the user, and its wrapper receives one shell-quoted string in `$1` to re-evaluate. A script written for either variable doesn't work when assigned to the other.